**A confident answer about a requirement that has since changed, from Claude Sonnet 5.5**

A research assistant built on Claude Sonnet 5.5 states a requirement from memory, and the requirement is no longer current. A web search would have caught the change. This sometimes happens on chat and knowledge-work tasks, and it weighs heaviest on research and support products. Where a search tool exists, the system prompt should direct the model to use it for things like what is allowed, required, or charged. Before that, delete tool-discouraging language such as "only use tools when strictly necessary" or "minimize tool calls."